`client.get`, `client.post` and the other HTTP verb methods of the Anthropic TypeScript SDK send requests to undocumented endpoints. The library's types cover the documented Claude API, and these methods reach paths outside it. Options configured on the client, such as retries, still apply to these requests. In this example, `client.post` takes the path first and then an object holding `body` and `query`:

```typescript
await client.post("/some/path", {
  body: { some_prop: "foo" },
  query: { some_query_arg: "bar" }
});
```